Speaking into another application on a computer and having the words typed where the cursor sits is the job of quick write, a Claude voice feature. Users dictate with Claude, and the resulting text lands in the app they are using. The Claude changelog introduced quick write on December 17, 2026, describing it then as rolling out in beta.